Swapping Claude Opus 4.5 for Claude Opus 5.6 in a Claude API request that relies on defaults changes one setting from `high` to `medium`. The same change happens with Claude Sonnet 5.6 or Claude Haiku 5.5, while Claude Fable 5.2 keeps `high`. The setting is the effort parameter, which Claude Opus 4.5 supports. Not every Claude model does: those listed without a default value lack support for effort.